The chief operating officer of a bicycle shop chain has an accusatory letter about a store slogan and asks in-house counsel what the company can do about it. Step 4 of receive mode in the cease-desist skill of Anthropic's ip-legal plugin (claude-for-legal repository) tells Claude to present 4-5 options with tradeoffs. The skill lists six to draw from:

- A: comply quickly
- B: negotiate
- C: respond firmly (reject)
- D: ignore (and preserve)
- E: pre-empt with a declaratory judgment action or cancellation
- F: file to cancel the sender's mark at the TTAB or invalidate their copyright registration

Each option comes with when it fits, its tradeoff and a next step. Claude then recommends one with two sentences of rationale and is told to be specific about why. The output is a draft for attorney review.